**The matter-workspace skill and retention**

The matter-workspace skill of Anthropic's employment-legal plugin, in the claude-for-legal repository, does not enforce retention. When a matter (one client engagement's folder) is closed with `/employment-legal:matter-workspace close <slug>`, it is archived under `matters/_archived/<slug>/` rather than deleted, and it stays readable there. The skill declares retention policy to be out of its scope.